**When Claude runs `curl` against our service from a Slack channel, doesn't it have to type the token into the command?**

It doesn't. Claude Tag supplies the authentication. Say a Bundle attached to your support channel holds a credential for `billing.example.com`. Claude runs a command such as `curl` to call that host over HTTPS. Claude Tag allows the request and adds one of two things to it: the secret itself, or an access token that Claude Tag gets by using the secret.

Claude Tag doesn't hand the secret to Claude, although Claude would see it if the service repeated it in a response. Your systems add these credentials through the Claude Tag API, a beta for Claude Enterprise organizations only.